The Claude Coding integration in monday.com lets teams connect Claude in the monday dashboard, then plan and assign tasks to agents. Claude Managed Agents executes in the customer's own environment. Results and updates land back on the ticket before the task hands off to the next agent or to a human for review. An August 2026 claude.com article says the work runs from business need to working code and back to the business user.